A newly hired investigator is handed one flagged physician and needs the evidence in a single place. The fraud-detection skill in Anthropic's Claude for Healthcare plugin writes a referral packet for each provider: `packet-<npi>.html`, named for the National Provider Identifier (NPI), plus an `.xlsx` file.

The packet contains the exposure in dollars, a scheme narrative and the implicated claim lines. For each finding it shows the exact triggering row from the National Correct Coding Initiative (NCCI), Physician Fee Schedule (PFS), List of Excluded Individuals/Entities (LEIE) or Local Coverage Determination (LCD) data. It also includes the adjudicator's reasoning and a verbatim policy excerpt, drawn from MLN1783722, the NCCI Policy Manual, or the governing LCD or state-manual paragraph.

The investigator reaches the packet from the run's `index.html` dashboard. Its contents are indicators for review, not a determination of fraud.